**The `client.beta.vaults` namespace (Claude Managed Agents, Ruby SDK)**

`client.beta.vaults` gathers the Ruby SDK's operations on vaults, the objects that hold credentials for Claude Managed Agents sessions. Methods directly on the namespace act on a whole vault: `create` makes one and `archive` archives one. Methods on the nested `credentials` namespace act on what a vault contains: `client.beta.vaults.credentials.create` adds a credential, and `client.beta.vaults.credentials.update` rotates an existing one.

```ruby
vault = client.beta.vaults.create(
  display_name: "Alice",
  metadata: {external_user_id: "usr_abc123"}
)

client.beta.vaults.archive(vault.id)
```